# Support reply: "We listed two fallback models and neither one answered"

Hello,

You're using server-side fallback on the Claude API (beta `server-side-fallback-2026-07-01`), which retries a refused request on another model. Your requests name `claude-fable-5` and list two models in `fallbacks`, with `claude-opus-4-8` first. Here is what can explain each of the three outcomes that you reported.

**A refusal from your staging workspace.** You mentioned that staging sets the rate limit for `claude-opus-4-8` to 0. That blocks the fallback and ends the chain. You get the `claude-fable-5` refusal, your second entry never runs, and `stop_details.recommended_model` is `null`.

**Refusals during peak traffic in production.** If `claude-opus-4-8` is rate limited or overloaded, the result is again the earlier refusal with no move to the second entry. Its 429 or 529 isn't relayed to you. The difference from staging is that `recommended_model` names `claude-opus-4-8`.

**A server error.** After a fallback attempt has begun, a server error from it reaches you just as it would if you had called that model directly, so your usual error handling applies.

Please keep a code path for refusals, since other conditions also end a request with no retry and a `null` recommendation:

* The refusal falls in an excluded category.
* Default routing has no model for that category.
* A tool-use block is still open in a stream.
* A compaction summary was declined.

Should you adopt message threads, the API might skip a fallback model there. Requests that use structured outputs or strict tool use have additional no-fallback cases.

Regards,
Developer support